Hume AI was founded in 2021 by Alan Cowen to advance the field of emotionally intelligent AI. Anthropic's case study of the company says Cowen started it after recognizing that more comprehensive data and research were needed. The company's founding purpose, according to the same case study, was to build AI systems optimized for human wellbeing.